**Q: Steps in the Small Business plugin's brand-style skill, in order?**

There are five. First, Claude shows what is set now, playing back any stored brand settings. Second, it captures the brand from a website link or a plain-words description. Third, it previews the candidate brand on a sample page before anything is saved. Fourth, it asks how outputs should arrive, such as visual artifacts or Word docs. Fifth, it saves the settings once the owner approves. The skill is part of Anthropic's Small Business plugin in the anthropics/knowledge-work-plugins repository on GitHub, and the settings it saves apply to the pages and documents the plugin produces afterward.